Halfway through a credential sweep on a warehouse inventory agent, a developer has found three API keys and wonders whether to delete them all now. She calls the Claude API with each one from outside the sandbox and reads the `anthropic-organization-id` response header. Two values match the **Organization ID** of her company, which runs the sessions. The third belongs to a barcode vendor that isn't on her trusted list.

In the migration for `limited` cloud sandboxes on Claude Managed Agents (beta), the key-removal step targets each API key that another organization owns, so only the vendor's key goes at this point. The two keys owned by the session's own organization stay until a separate job moves their remaining calls out and removes them.

This header test must not be used on a token sent to a `/v1/claude_code/routines/` URL, because a valid request starts a run.